**Q: Asked Claude a big research question with the web search tool and the answer just stopped partway, with `stop_reason: "pause_turn"`. Do I start over, or send "please continue"?**

Neither. The Messages API can pause a search turn that runs long, and you resume by sending the paused assistant message back, unmodified, in a new request. This Python SDK loop does that:

```python
import anthropic

client = anthropic.Anthropic()
messages = [{"role": "user", "content": "Compare recent quantum computing results."}]
while True:
    response = client.messages.create(
        model="claude-opus-5-6",
        max_tokens=4096,
        messages=messages,
        tools=[{"type": "web_search_20250305", "name": "web_search", "max_uses": 5}],
    )
    messages.append({"role": "assistant", "content": response.content})
    if response.stop_reason != "pause_turn":
        break
```

Requests that enable Resumable Messages (beta) are the exception: they continue with the response's resumption token.